One request is enough to open a Claude Managed Agents session and hand it its first messages. Without this shortcut, the session is registered as `idle` and a second call delivers the events. With it, the events are handled in the order given, and the session never passes through `idle`, so a client should check `status` on the create response instead of waiting for an `idle -> running` transition. If any event fails validation, no session is created. The optional array that carries them is `initial_events`.